An internal auditor at a logistics company keeps a spreadsheet where colleagues note, from memory, when they opened a particular contract in Claude.ai. The notes are incomplete, and he wants a record that does not depend on recollection.

The Compliance API already logs this. Each time a user views a file in Claude.ai, the feed at GET `/v1/compliance/activities` holds a `claude_file_viewed` activity (the ClaudeFileViewed object). He can request only these:

```
GET /v1/compliance/activities?activity_types[]=claude_file_viewed
```

Every such activity has a required `claude_file_id`, like "claude_file_01HX...", which he matches against the contract's ID. The fields `claude_artifact_id`, `claude_project_id` and `filename` are optional and may be null, so his matching should rely on `claude_file_id` and not on the name. He keeps paging until `has_more` is `false`.